Anyone weighing a production rollout should know the terms attached to this code: use is at the user's own risk, there are no warranties or guarantees, support may be limited or unavailable, and the developers disclaim responsibility for issues, data loss or damages. Bugs may be present, and mission-critical environments may be a poor fit. These terms appear in the README of the Claude Customer Support Agent quickstart, which describes the project as an "as-is" prototype in pre-release, beta or trial form that is not intended for production use.